A platform engineer named Sofia watched her company's Claude Enterprise Owner change the starting model for everyone, yet Claude Code in her terminal and editor kept opening on the old one. Her laptop had a configuration file pushed out by IT months earlier.

That file is `managed-settings.json`, which organizations use to configure Claude Code. When it sets `model`, that setting takes precedence: Claude Code CLI and IDE start on that model and ignore the default chosen in Organization settings > Models. The file only affects sessions on the device that has it. To make Sofia's sessions follow the organization default, IT would remove `model` from managed settings. Anthropic recommends setting the default in Organization settings > Models alone for consistent behavior across Claude Code surfaces. CLI versions earlier than 2.1.199 don't pick up the organization default at all.